**My writer subagent fetches a page fine when the main agent calls it, but gets refused when my reviewer agent calls it. Same agent, same URL. How?**

The caller's lists travel down the chain. In a Claude Managed Agents (beta) multiagent session, an agent in the `predefined_agents` list of `subagents` is bound by three sets of per-tool domain lists, all enforced at once:

- its own `allowed_domains` and `blocked_domains`
- those of any agent that called it
- the current lists of the agent that the session runs

So if your reviewer's `web_fetch` entry blocks that host, or has an `allowed_domains` list that doesn't cover it, the writer is restricted too while the reviewer is its caller. The refused fetch shows up as an `agent.tool_result` event with `is_error: true` and the code `url_not_allowed`.